Keeping pace with autonomous threats is the purpose of automating detection and response so that security reactions happen at machine speed. Anthropic forecasts growth in automated agentic systems that do this work. Its 2026 Agentic Coding Trends Report states the prediction as "Agentic cyber defense systems rise," one of three security forecasts grouped under Trend 8.